Nothing personal is supposed to enter a user's practice configuration unless the user types it or approves it. To keep to that rule, setup builds a fresh professional profile from typed answers and three seed documents (privacy policy, data processing agreement template, reference privacy impact assessment), and it leaves `~/CLAUDE.md`, personal Claude history, other conversations and ambient context unread as inputs. Relevant details that already appear in the conversation are used only after asking. These are instructions to Claude in the cold-start-interview skill, which sets up the privacy-legal plugin in the anthropics/claude-for-legal repository.